Admin and billing are the two Claude Platform organization roles that carry automatic access to all workspaces, the units an organization uses to separate projects, environments or teams. A member promoted to either role gains that access with the promotion. The access lasts only as long as the role does. When an admin or billing member is demoted to user or developer, they lose every workspace except those in which a role was manually assigned to them.